All Claude models, one API: that is the shape of search results support on one of the platforms that host Claude. A developer there can send `search_result` blocks, meaning passages with a source and title for Claude to cite, in Messages API requests to any model, but won't find Managed Agents listed for the feature. Microsoft Foundry is a platform that fits this description.